For months, the Claude Code rules that IT pushed to company laptops worked. Then an Owner of the Claude Enterprise organization added one setting in the admin console, and Hana, the security engineer, noticed the laptop rules had stopped applying.

Claude Code has two channels for managed settings: server-managed, defined in the admin console, and endpoint-managed, deployed to devices by IT. Both occupy the same highest-priority tier and use the same JSON format, but they don't merge. The first source that delivers a non-empty configuration wins. Server-managed settings are checked first, and if they deliver any keys at all, endpoint-managed settings are ignored entirely.

Hana can run `/status` in Claude Code to see which managed source is active. Any rule she needs while server-managed settings are in use has to be set in that channel too.